The Code Modernization plugin for Claude Code is not tied to one language or one style of migration, according to its README. The README says it "works with any language and any kind of move" and names three kinds: a newer version of the same technology, a rewrite in another technology, and a rebuild on a new architecture.